**Custom hostname or own TLS certificate for Claude Gateway on Cloud Run**

Serving Claude Gateway under a custom internal hostname, or with a TLS certificate the operator supplies, takes two steps on Cloud Run. The operator places an internal Application Load Balancer of their own in front of the service, since the example Terraform module in anthropics/claude-code does not create one. The module's `ingress` input also changes from its default, `INGRESS_TRAFFIC_INTERNAL_ONLY`, to `INGRESS_TRAFFIC_INTERNAL_LOAD_BALANCER`.